The plan-zoom-integration skill in the partner-built Zoom plugin, published in Anthropic's knowledge-work-plugins repository, specifies how a Zoom integration plan should finish. The sixth and final step of its workflow reads: "End with the smallest deliverable that proves the architecture." Claude is therefore directed to close the plan by naming a minimal piece of work that demonstrates the chosen design.